**Any pre-flight checks before I walk away from a long Claude Code task?**

Test your choice against whatever would stop it. With Remote Control, where Claude runs on your machine and you steer remotely, make sure the computer will stay on. Then open the session in the Code tab of the Claude app.

For a cloud session, which runs in a cloud VM from a fresh clone of your repository, look for unpushed work first:

```
git status
```

Push what the task needs. Only after that, start the session with `claude --cloud` followed by a description of the task:

```
claude --cloud "Write tests for the latest commits"
```